**Finished the Patchstack setup with the Claude plugin. How do I find out what's left?**

That is the job of the plugin's "next" skill. The Patchstack plugin, listed in the Claude marketplace, connects a JS/Node project to Patchstack, and "next" is the skill intended for use after Patchstack setup. It says where the project's Patchstack setup stands, and it tells you the one thing to do now. The skill's description gives examples of what a person might say at that point: "done", "next" or "what now?". Any of those short messages after setup is the kind of moment that the "next" skill is meant for.